**Q: If a Claude model accepts both a fixed thinking budget and adaptive thinking, shouldn't I choose the budget? It seems to give me more control over cost.**

Choose adaptive thinking on any model that accepts both. For control over depth and cost there, adjust the effort setting. The fixed budget belongs to extended thinking (`thinking.type: "enabled"` with `budget_tokens`), which is deprecated on Claude Platform and makes sense in just two situations. The first is when you need thinking from a model that rejects adaptive thinking. The second is when you maintain existing code that sets a thinking budget and haven't yet been able to migrate it. Every other case, new code on a model with both options included, calls for adaptive thinking.